An office manager rolling out Claude for Work on the Enterprise plan gets a worried question at a staff meeting. An employee has heard that training data can include details about real people and asks whether Anthropic might use them to send him sales emails or build a file on him.

Anthropic says it uses personal data included in its training data for one purpose only: to help its models learn about language and how to understand and respond to it. It does not use such personal data to contact people, to build profiles about them, to try to sell or market anything to them, or to sell the information itself to any third party. The manager can relay those four exclusions directly, along with the point that such data may appear in training only incidentally rather than being sought out.